On the morning before Valentine's Day, two developers at a florist each rewrote the instructions of the bouquet-suggestion assistant. Both saw success responses. By noon only one rewrite was in effect, and the logs showed no failures.

Both requests to Claude Managed Agents had left out `version`. An agent update (`POST /v1/agents/{id}`) without it applies unconditionally. When two such updates run concurrently, the most recent silently replaces the other, and neither caller receives an error. A body like this one never reports a conflict:

```json
{"system": "Suggest bouquets from today's stock."}
```

For people editing by hand, the recommended form includes the version that the editor last read:

```json
{"version": 11, "system": "Suggest bouquets from today's stock."}
```

The slower developer then gets a 409, since the agent has moved on, and can re-read it and retry.